**Q: I never asked for the Knowledge Work marketplace in Claude. Since it came by default, I guess it's permanent?**

It isn't. Knowledge Work is the Anthropic-built plugin marketplace that Claude adds by default, and you remove it the same way as any marketplace you added yourself. Open Customize, find the marketplace in the Plugins section, click the menu button in the right corner, and select "Remove."

If you want it back later, it's among the curated options: on the Plugins page click "Add," select "Add marketplace," choose Browse Anthropic sources, click "Add" next to Knowledge Work, and then click "Done."